An app that already gives tools to Apple's on-device model can keep them when a session switches to Claude. Under Claude for Foundation Models (a beta Swift package for iOS 27, macOS 27, visionOS 27 and watchOS 27 betas), Claude issues the call and the Foundation Models framework executes the tool locally. These are client-side tools: types conforming to `Tool`, listed in the `tools:` array when the session is created with a `ClaudeLanguageModel` as `model`.

```swift
let session = LanguageModelSession(model: model, tools: [FindRestaurantsTool()])
```